`budget_reached` is the `stop_reason` that a Claude Managed Agents session reports when its spend hits the session budget, the hard cap set at creation. The session pauses and its status becomes `idle`; it does not move to `terminated`. Both the history and the sandbox are kept. Changing the budget or removing it makes the paused work resume automatically.